A community theater's stage manager has volunteered to cook dinner for the cast after the final performance. He has a chili recipe and a loose idea for a side dish, but he is staying in an unfamiliar part of town. He doesn't know which shops are close, whether they have his ingredients, or how to get everything to the kitchen between rehearsals.

The Instacart plugin, an add-on in the Claude marketplace, matches each of these questions. According to its listing, the plugin lets users find nearby stores, check product availability, and turn meal ideas and recipes into delivered groceries. Finding nearby stores covers the neighborhood he doesn't know. Checking availability addresses whether the ingredients can be had. Because the listing names both meal ideas and recipes, his written chili recipe and his rough side-dish idea both fit.

He adds it by selecting "Add to Claude" on the Instacart listing.